**Q: The Claude Desktop Code tab made me sign in again after only ten days. Same laptop, same account, same org, plain local sessions. Is that normal?**

That's more often than expected. For local, WSL, and SSH sessions, a prompt up to about once a month is routine. Being asked again within three weeks, with the same account and organization on the same computer, calls for a version check.

1. Check which version of Claude Desktop you're running.
2. If it's older than v5.11492.0, update the app.
3. If the early prompts continue on v5.11492.0 or later, contact support.

These steps are for local, WSL, and SSH sessions. A card in a Remote Control session can come from Trusted Devices, which can ask for a more recent sign-in.